**Moving off `unrestricted`: what does the replacement look like in Python?**

*The agent only talks to `api.example.com`, though it also runs `pip install` now and then.*

Use `limited` networking with an explicit host list, the way to reduce the risks of `unrestricted` in a Claude Managed Agents (beta) cloud environment. With the Python SDK's `client`:

```python
environment = client.beta.environments.create(
    name="python-dev",
    config={
        "type": "cloud",
        "networking": {
            "type": "limited",
            "allowed_hosts": ["api.example.com"],
            "allow_package_managers": True,
        },
    },
)
```

`allowed_hosts` opens `api.example.com`; entries are bare hostnames or wildcard patterns without scheme, port or path. `allow_package_managers`, which defaults to `false`, adds public package registries and code hosts such as `pypi.org` and `github.com`. Access is granted by host, not by operation, so uploads such as `git push` to an allowed host are possible.